If one analytics read fails to return, say Stress test impact, the drift analysis still keeps Volatility & risk drivers and Allocation vs. closest model. The three reads in its Risk & Scenario Analysis section are independently omittable, and a missing one never drags the others out. Claude is directed to assemble the Step 2b results this way by portfolio-rebalance-review, a skill in Anthropic's Claude for Financial Advisors plugin.